**Design note: loud and silent changes in a move to Claude Sonnet 5.6**

A shared Messages API wrapper that serves several teams needs two kinds of safeguards before it targets `claude-sonnet-5-6`.

*Changes that surface as errors.* A validation step can catch these before sending. It should reject a thinking type of `"disabled"`, left over from models such as Claude Sonnet 5, or `"between_tools"`, left over from Claude Sonnet 5.5. Each yields a 400 `invalid_request_error` whose text says the type "is not supported for this model" and points to `"thinking.type.adaptive"` with `"output_config.effort"` at `"low"`. Validation should also refuse `temperature`, `top_p`, `top_k`, a trailing prefilled assistant turn, and the forced tool choices `any` and `tool`, leaving `auto` and `none`. History handling must preserve everything ahead of any thinking blocks that are sent back. Each of these violations can return a 400.

*The change that produces no error.* Callers coming from Claude Sonnet 4.6, Claude Sonnet 4.5, Claude Sonnet 4, or Claude Haiku 4.5 may never have set `thinking`, and their requests ran without it. Claude Sonnet 5.6 accepts those requests and runs them with thinking.

*Plan for callers that ran without thinking.* The wrapper sends adaptive thinking or omits the field, starts at `low` effort, raises `max_tokens` (`maxTokens` in Java and PHP, `MaxTokens` in C# and Go), and handles thinking blocks. As a reference, a Claude Sonnet 5 request with 4096 tokens, `"disabled"`, and `high` effort becomes 20000 tokens, `"adaptive"`, and `low`. Any resulting limit over 21,333 goes to a streaming path, which the SDK requires.

*Latency fallback.* The order is `low` effort, then prompting for less thinking at some risk to quality, and finally Claude Sonnet 5.5 with `"between_tools"`.